Exam week arrives, and a flashcard generator that idles most of the term suddenly sends the Claude API many times its usual traffic. The on-call developer sees a wave of 429 responses. His alerting rules, written in early 2025, treat 529 as the sign of a traffic surge, so the dashboard labels the incident wrongly.

Anthropic noted this change on August 11, 2025. Some customers might encounter 429 (`rate_limit_error`) errors after a sharp increase in API usage, because of acceleration limits on the API. Before then, similar scenarios produced 529 (`overloaded_error`) errors.

The sudden jump in the flashcard app's volume fits that description. The developer updates his alerting and error handling so that `rate_limit_error` following a steep rise in usage is recognized as a possible acceleration limit, instead of watching only for `overloaded_error`.